**Where does a customer-billed Claude request actually execute?**

*I pictured Linked billing as a proxy into the customer's account.*

That picture is wrong: only the charge moves. With Linked billing (in beta, part of Claude Platform OAuth), your back end sends the request as your app's operator service account, a non-human account in your Claude organization, and the request runs there even though Anthropic bills the customer's organization.

Your settings therefore govern it: your rate limits, usage tier, model access, and service tier, along with your data retention and encryption keys. Plan capacity accordingly, since traffic that customers pay for is subject to your organization's rate limits, and it can use only the Claude models that your organization has access to.